# Architecture decision record: default Claude Opus version for a product sold on several clouds

**Context.** Our coding agent ships to customers on whichever platform they already use. It depends on task budgets, which give the model an advisory token allowance for a full agentic loop. Six platform offerings have the feature: the Claude API, Claude Platform on AWS, Claude Models on Google Cloud (Anthropic managed), Claude Models on Google Cloud (Google managed), Microsoft Foundry (hosted on Anthropic) and Microsoft Foundry (hosted on Azure). In all six the route is the Messages API and the status is Beta.

**Constraint.** Model coverage is uneven. The Claude API lists 15 models, the Google Cloud offerings and Anthropic-hosted Foundry list 14, AWS lists 11, and Azure-hosted Foundry lists 6. The shortest list determines what can serve as a universal default.

**Options considered.**
1. *Claude Opus 5.6.* It is listed on five of the six offerings. The gap is Azure-hosted Foundry, whose Opus entries are 5.5, 5 and 4.8.
2. *Claude Opus 5.5, Claude Opus 5 or Claude Opus 4.8.* Each is listed on all six.
3. *Claude Opus 4.7.* No lower-numbered Opus is listed for task budgets, and this one has the same gap as Claude Opus 5.6.

**Decision.** Claude Opus 5.5 is the default, as the highest-numbered Opus listed everywhere. Customers on the Claude API, AWS, either Google Cloud offering or Anthropic-hosted Foundry may select Claude Opus 5.6 or Claude Opus 4.7.

**Consequences.** Setup must ask Foundry customers which hosting they use. For Azure hosting, it hides Claude Opus 5.6 and Claude Opus 4.7 whenever task budgets are enabled. Our customer notes describe the feature as beta on every platform.